A QA engineer at a furniture retailer sees his checkout-testing agent miss every button in the same direction. For clicks consistently offset one way, Anthropic's May 13, 2026 guide "Best practices for computer and browser use with Claude" (covering Opus 4.6, Sonnet 4.6, Haiku 4.5 and Opus 4.7) lists three likely causes.

First, `display_width_px` / `display_height_px` may not match the image sent; set them to the resized screenshot's exact dimensions, not the native resolution. Second, the screenshot may exceed API limits and be silently downscaled; pre-downscale to 1280x720 or use `compute_max_api_fit`, which finds the largest resolution that fits while preserving aspect ratio. Third, the image may precede the instruction; move the text before it in the content array.

```python
import math

# 1568 for 4.6 family, 2576 for Opus 4.7
MAX_LONG_EDGE = 1568

# 1.15MP for 4.6 family, 3.75MP for Opus 4.7
MAX_PIXELS = 1_150_000

def compute_max_api_fit(native_w, native_h):
    aspect = native_w / native_h
    h_from_pixels = math.sqrt(MAX_PIXELS / aspect)
    w_from_pixels = h_from_pixels * aspect

    if native_w >= native_h:
        w = min(w_from_pixels, MAX_LONG_EDGE)
        h = w / aspect
    else:
        h = min(h_from_pixels, MAX_LONG_EDGE)
        w = h * aspect

    w = min(w, native_w)
    h = min(h, native_h)
    return int(w), int(h)
```